A retried webhook delivery that Cloudflare serves from a different isolate can slip past duplicate detection in the claude-quickstarts Cloudflare Containers demo, and the design tolerates that. The server makes claiming a work item atomic, and each session's container is fetched if it exists or created if it does not. Those two properties are why correctness does not rest on the Worker's best-effort deduplication, which records event IDs in isolate memory with separate "handled" and "in flight" tracking.